Volunteers at a food bank snap photos of donation labels for an inventory app. Plenty of the pictures arrive mirrored by a front camera, out of focus, or grainy from a dim storeroom. The developer has been asking people to retake them.

Claude Fable 5 is trained for this situation: it uses bash and crop tools to handle images that are flipped, blurry, or noisy. A bash tool runs shell commands, and a crop tool cuts out one region of a picture.

The practical step is to give Claude Fable 5 those two tools along with the photo, so that the model can work on a difficult image itself when reading the label. Vision is one of the areas in which Claude Fable 5 improves on Claude Opus 4.8.